**Decision guide: when to use /comp-analysis and what to connect**

This guide covers the comp-analysis skill of the HR plugin (`human-resources`) in Anthropic's knowledge-work-plugins repository.

**Does the question fit the skill?** It fits if it resembles a trigger in the skill's description: "what should we pay a [role]", "is this offer competitive", "model this equity grant", or an upload of comp data to find outliers and retention risks. To call it explicitly, run `/comp-analysis $ARGUMENTS`, whose argument hint is `<role, level, or dataset>`.

**Do you want verified market figures?** Connect a tool for the placeholder `~~compensation data`. Claude then pulls verified benchmarks by role, level and location, and checks your bands against real-time market data.

**Do you want employee pay pulled in for you?** Connect a tool for `~~HRIS`, the placeholder for a human resources information system. Claude then retrieves current employee compensation data for band analysis and automatically identifies outliers and retention risks.

**Do you need employee-level placement in the report?** The output template includes a Band Analysis table only if data is provided. That table lists each employee's current base, the band minimum, midpoint and maximum, and a position of Below, At or Above. The template's other parts are a Market Benchmarks table with a sources line and a Recommendations section, which covers compensation recommendations, equity considerations and retention risks if applicable.

**How should the data be handled?** The skill's tips call comp data sensitive and tell users to keep it confidential. According to the skill, results stay in the user's conversation.